The developer of a sprint-planning bot connects Claude to an issue tracker through an MCP server. She wants the tracker's tool descriptions reused from turn to turn, and she knows the usual advice is to mark the last tool in the list. Her trouble is that she can't tell which of the server's tools will come last.

The Claude API handles this case for prompt caching. In the request's `tools` array, the `mcp_toolset` entry stands for a set of tools that gets expanded, and the developer doesn't control their order. She therefore places the cache breakpoint marker on the `mcp_toolset` entry itself:

```json
"cache_control": { "type": "ephemeral" }
```

The API applies the breakpoint to the final expanded tool, so it lands on the last tool in the set, whichever one that turns out to be.